# True or false: five claims about Access Transparency

Access Transparency writes an `anthropic_access` activity to the Compliance API Activity Feed when an Anthropic employee views an organization's covered content. Judge each claim before reading the answer.

**1. "Having Enterprise Data Controls means we still need to request approval before attaching a customer-managed encryption key (CMEK)."** False. Enterprise Data Controls and Enterprise Frontier Safeguards include the Access Transparency approval. Organizations without them ask their Anthropic account representative. In either case, approval by itself doesn't turn the feature on.

**2. "A key is attached somewhere under our parent organization, so we're covered."** False. Attaching a key doesn't turn on Access Transparency for other organizations under the same parent. Even an organization with its own key already attached might not have it on, and the account representative can check.

**3. "On Claude Platform on AWS, `AnthropicFullAccess` covers the IAM permissions."** True. It includes `UpdateComplianceSettings` for the **Compliance API** toggle and `ListComplianceActivities` for the feed. You still sign in to the Claude Console from the AWS Console with the Admin role and turn on the toggle at platform.claude.com/data-controls/compliance before reading.

**4. "The event names the employee."** False. `actor` is always `{ "type": "anthropic_actor", "email_address": null }`, since individual identity is not disclosed. `accessor_department` gives the team, such as `Safeguards`, and the `reason_code` enum gives the reason, such as `safety_review`.

**5. "Every event has a `user_profile_id`."** False. This tagged `uprof_...` ID names the user profile that the accessed or preserved content was created under, and it appears only when there was one.